**Which add-ins apply when a team uses Google's editors**

Lena coordinates volunteers for a food bank. The finance committee keeps its budget in Excel, while the volunteer rota lives in Google Sheets and the newsletter in Google Docs. She heard that Claude works inside office software and wonders whether one set of add-ins handles all of it.

Claude for M365 answers only part of her question. It is a set of Claude-powered add-ins for four Microsoft 365 apps: Excel, PowerPoint, Word, and Outlook. The finance committee's budget falls within that scope, through Claude for Excel. Google Docs, Google Sheets, and Google Slides are handled separately from Claude for M365. For the rota and the newsletter, Lena should turn to the support article "Use Claude in Google Docs, Sheets, and Slides" at support.claude.com/en/articles/16951679.